The `packages` dict in Anthropic's Python async tool loop example for the Claude Messages API maps each running call's `tool_use_id` to the name of the package being tested. The name is saved when the background work starts and popped when the call finishes. Its purpose is to put the package name in the result if the call fails or is stopped.

```python
packages: dict[str, str] = {}

# when the call starts
packages[tool_use_id] = package

# when the call finishes
package = packages.pop(tool_use_id)
```